**Placing separate values at different points in a Claude Code skill**

Some skills need each input in its own spot. With `/migrate-component SearchBar JavaScript TypeScript`, the component name, the starting language and the target language belong in three places. Claude Code numbers the arguments starting at 0, so this skill receives `SearchBar`, `JavaScript` and `TypeScript` in that order:

```yaml
---
name: migrate-component
description: Migrate a component from one language to another
---

Migrate the $0 component from $1 to $2.
Preserve all existing behavior and tests.
```

This `$N` notation abbreviates the longer positional form, `$ARGUMENTS[N]`.